`component-schemas.md` is a reference file of the create-cowork-plugin skill, which belongs to the cowork-plugin-management plugin in Anthropic's GitHub repository anthropics/knowledge-work-plugins. Its full path is `cowork-plugin-management/skills/create-cowork-plugin/references/component-schemas.md`. Titled "Component Schemas", it gives detailed format specifications for every plugin component type, including skills, agents and hooks, and it is meant to be consulted when implementing components in Phase 4.